Keeping every pod of a Claude Managed Agents sandbox install under the restricted Pod Security Standard is the installer's job, because the `cma-sandboxes` chart leaves namespace creation to you. Make the namespace with `kubectl create namespace cma`. Enforcement then comes from two namespace labels, one naming the level (`enforce=restricted`) and one naming the version (`enforce-version=latest`):

```sh
kubectl label namespace cma pod-security.kubernetes.io/enforce=restricted pod-security.kubernetes.io/enforce-version=latest
```